**Q: We run self-hosted Claude Managed Agents 0.16.0 behind a corporate proxy. Is the upgrade just a matter of swapping in the new release, or does the network need attention?**

The network needs attention. Upgrades of self-hosted Claude Managed Agents from 0.16.0 or earlier carry extra network work whenever traffic to or from your server goes through a proxy, a firewall, or a model gateway. Your proxy puts you in that group.

Look at both directions. For inbound traffic to your server, check path-based rules (the new release calls `/cma-server/` paths) and, on Kubernetes, whether the sandbox dispatcher's `ANTHROPIC_BASE_URL` redirects. For outbound traffic to your inference provider, check whether anything adds `cache_control`, filters headers or fields, rejects streaming, or rejects web tools. Each of these can make requests or model calls fail on the new release.